How much Zoom API quota is left can be read from the response itself. The count of requests still available is in `X-RateLimit-Remaining`, and the maximum for the current window is in `X-RateLimit-Limit`. Whether the limit is per-second or daily shows in `X-RateLimit-Type`, as `QPS` or `Daily-limit`. The endpoint's class, one of `Light`, `Medium`, `Heavy` or `Resource-intensive`, is in `X-RateLimit-Category`. These headers are described in "Rate Limiting Strategy", a page of the Zoom plugin in Anthropic's knowledge-work-plugins repository.